Before swapping one Haiku generation for the next, a developer needs to know what will be different afterward. For an application running on Claude Haiku 4.5, that question is answered by the Claude Haiku 5.5 migration guide. The move is worth considering because version 4.5 now counts as legacy, although it remains available, while the Haiku model that Anthropic treats as current is Claude Haiku 5.5.